**MCP tools are visible but never called**

An agent built on the Claude Agent SDK may see a Model Context Protocol (MCP) server's tools and still leave them unused. Confirm that permission was granted for those tools. For a server named `claude-code-docs`, a wildcard entry auto-approves every call to that server's tools. In Python the entry goes in `allowed_tools`:

```python
options = ClaudeAgentOptions(
    mcp_servers={
        "claude-code-docs": {
            "type": "http",
            "url": "https://code.claude.com/docs/mcp",
        }
    },
    allowed_tools=["mcp__claude-code-docs__*"],
)
```

The general form is `mcp__servername__*`, and the matching TypeScript option is `allowedTools`:

```typescript
allowedTools: ["mcp__claude-code-docs__*"]
```